**Where custom output styles cannot be chosen in Claude Code**

Picking a custom output style is blocked in two situations in Claude Code. One is when the choice comes over Remote Control, and the other is when it comes from a relayed message. An attempt through either route fails, and Claude Code reports the restriction with the error `Custom output styles can't be selected over Remote Control or from a relayed message`.